Claude sometimes switches browsers in a Claude Cowork task after only notifying the user, and sometimes asks first. It asks when the user requested a browser by name, say "use Claude in Chrome", and that browser turns out to be unavailable. It notifies and carries on with the alternative when the unavailable browser was simply the default. That default, either the built-in browser in Claude Desktop or the Claude in Chrome extension, comes from the "Preferred browser" setting.